**Q: Our team already has preferred databases. My assumption is that the Bio-Research plugin in anthropics/knowledge-work-plugins only works with the servers set up in its `.mcp.json`. Is that right?**

No. The plugin's CONNECTORS.md describes plugins as "tool-agnostic", meaning that they lay out workflows in terms of categories, such as literature, clinical trials and chemical database, rather than specific products. The `.mcp.json` file does pre-configure specific MCP servers, which are the integrations that connect the plugin to data sources and tools. According to CONNECTORS.md, however, any MCP server in the same category works. For instance, ChEMBL is the included server for the chemical database category, and PubChem and DrugBank are named as other options for it.